Dmitri has buttons showing in his mail assistant's chat, but clicking them does nothing yet. He needs to know what the browser should send and how it learns whether the operation worked.

The Actions Specification (v2) of the Claude Agent SDK email-agent demo defines the round trip as two WebSocket messages. An action instance is a pre-filled, one-click operation identified by its `instanceId`. To trigger it, the client sends:

```typescript
{
  type: "execute_action",
  instanceId: string,
  sessionId: string
}
```

The server reports the outcome with:

```typescript
{
  type: "action_result",
  instanceId: string,
  result: ActionResult,
  sessionId: string
}
```

The request carries only the two identifiers and no parameters. Because the reply repeats `instanceId`, Dmitri can match each result to the button that was clicked.